**Q: My workload already runs somewhere else. Can I use just the network-filtering part of Anthropic's sandbox tool, without it launching my process?**

A: Yes. The Anthropic Sandbox Runtime (srt) has a mode for this, `srt proxy`. It runs only srt's HTTP proxy and starts no sandboxed child process, and it is meant for a host that runs the workload elsewhere. The same thing is available as a single-file executable named `srt-proxy`, which you build with:

```bash
bun run build:srt-proxy
```

In this mode, a separate decider process determines which requests are forwarded. The file `docs/srt-proxy.md` in the `anthropics/sandbox-runtime` repository covers the command line, the decider protocol and the security model.